`$.fs.read`, `$.fs.list`, `$.fs.stat`, `$.fs.exists`, `$.fs.write`, `$.process.run` and `$.process.spawn` are a Claude Code mod's direct file and process calls. Under `hipaa-default`, the mod for HIPAA organizations, they meet the `blocked-tool` and `unread-ceiling` rules like the equivalent tool call (`Read`, `Write` or a `Bash` line), with `op` naming the call. A built-in mod passes here as the organization's does, unless a hook rewrote the call. So does the bundled `sec-default` mod's `$.fs.stat` of a `.claude` folder, or of a settings file or `keybindings.json` in one, as `next.origin.provenance` tells it.